`deletion_protection = false` is the line that lets `terraform destroy` remove the quickstart resources of the Anthropic Terraform provider (beta). Protection is on by default, and destroy stops with an error while it stays on. Add the line to both the `anthropic_beta_environment` block and the `anthropic_beta_agent` block, then run:

```bash
terraform apply
terraform destroy
```

The apply turns protection off. The destroy then deletes the environment and archives the agent.